**Q: I'm poking around the Zoom plugin for Claude and found a file called quality-management.md. What is it for?**

That file is a reference in the rest-api skill of the Zoom plugin, which sits under `partner-built/zoom-plugin` in Anthropic's knowledge-work-plugins repository on GitHub. Its full path is `partner-built/zoom-plugin/skills/rest-api/references/quality-management.md`. The file calls itself the "authoritative endpoint inventory for Quality Management," and it says that it mirrors the official Zoom API Hub OpenAPI document for that product area. In practice it is a set of tables covering the Zoom Quality Management API: each row gives an HTTP method, an endpoint path, a short summary and an operation ID.